**What exactly goes on the federation rule for admin CI?**

*We already have a service account for our builds. If I add a rule with the admin scope and point it there, is that everything Anthropic's Admin API needs?*

Check the service account as well, because two settings have to line up. The federation rule needs `oauth_scope: org:admin`, and the service account that the rule targets needs `organization_role` set to `admin`.

There is also a limit on who makes it. This one rule, the one that gives CI its `org:admin` access, must be created by a human in the Claude Console. Once it exists, the job names it through `ANTHROPIC_FEDERATION_RULE_ID` along with the other federation environment variables, and the SDK or `ant` CLI performs the token exchange.